**When does an in-code MCP server start connecting?**

A connection attempt starts the moment Claude Code handles the request that registered the server. This timing holds in the Claude Agent SDK for an SDK MCP server, meaning a Model Context Protocol (MCP) server that defines custom tools inside your own application code, when the registration arrives through a control request. The control request in question is named `initialize`.